**Looking up an arbitrary message ID with a review token**

A developer at a tutoring company is building an internal tool that fetches any conversation by its message ID. She already has a token that her team uses to investigate flagged traffic, so she tries it on a student's ordinary homework exchange.

That token can't read the exchange. On Claude Platform, the Safety Cases API (in beta, and part of the Compliance API) reads flagged messages with an access token that has the `flagged_messages:read` scope. A Safety Case is a case that Anthropic sends an organization to investigate, and it lists its flagged messages in `transcripts`. The access token can read a message only when one of the organization's Safety Cases lists it.

Her tool should therefore start from a Safety Case and read only the messages named there. In the Python SDK:

```python
client = anthropic.Anthropic()

item = client.beta.compliance.review.items.retrieve("msg_01XFDUDYJgAACzvnptvVoYEL")
```